**Leaving the loop does not always mean the session is over (Claude Managed Agents)**

Code that runs after the event loop should not label every exit as final. A Claude Managed Agents client breaks on any idle event whose `stop_reason` is not `requires_action`, and those reasons come in two kinds. Terminal reasons form one kind. The other is the non-terminal case in which the session stopped on its budget, reported on `session.status_idle` as `budget_reached`.